**Q: I registered a hook in the Claude Agent SDK for Python. Shouldn't I describe it in my system prompt so Claude knows to call it?**

There is nothing for the model to call. In the Claude Agent SDK, a hook is a Python callback that the SDK fires automatically on lifecycle events, and it is invisible to the model. Tools work the opposite way: the model is aware of a tool because the tool appears in its tool list, and it picks from that list.

A hook's output can still reach the model. A `UserPromptSubmit` hook can return `additionalContext`, which the SDK weaves into the system context before the message goes out:

```python
return {
    "hookSpecificOutput": {
        "hookEventName": "UserPromptSubmit",
        "additionalContext": "MEMORIES FROM PREVIOUS SESSIONS:\n- [preferences] User prefers bullet points...",
    }
}
```

The model reads that text without knowing the hook exists.